Interaction shape, in the eval-audit-and-sweep audit checklist from Anthropic's "Picking the Right Model" workshop, refers to the form an eval's exchanges take, such as single-turn question answering, long multi-turn conversation or agentic work. The checklist says this shape should match the use case. A single-turn question-answering eval will not capture gains or regressions that only appear in long multi-turn or agentic settings. The limit runs the other way too, since an agentic eval will not isolate single-step reasoning quality.